**The `has conflicting version requirements` message in Claude Code**

`has conflicting version requirements` is the message Claude Code gives when installing a plugin fails because its version range for a dependency clashes with the range of an installed plugin. For instance, plugin A is installed and requires `~2.1` of a dependency, and plugin B requires `~3.0` of that same dependency. Installing plugin B fails with this message. Plugin A is left as it was, and so is the dependency.